**A working pattern to start from**

An evening-class instructor, Dmitri, is preparing a lesson on infrastructure as code. He wants a short sample in which one block borrows a value from another, using a workspace and an automated account that joins it.

The documented example for the `anthropic_workspace_service_account` resource, part of the public beta Anthropic Terraform provider, has that shape:

```terraform
resource "anthropic_workspace_service_account" "example_workspace_service_account" {
  workspace_id       = anthropic_workspace.example_workspace.id
  service_account_id = "svac_01SDCCSbTxrXDpWc1phhtcfK"
  workspace_role     = "workspace_admin"
}
```

Each line shows a different kind of input. The `workspace_id` is set by reference to another resource, `anthropic_workspace.example_workspace.id`, so no workspace ID is typed by hand. The `service_account_id` is a literal string, a sample ID beginning with `svac_`, which Dmitri's students would replace with the tagged ID of their own service account. The last line, `workspace_role = "workspace_admin"`, picks one of the four available roles.